A 300k-token prompt sent to Claude Sonnet 4.5 or Claude Sonnet 4 after April 30, 2026 would return an error, according to Anthropic's notice of March 30, 2026, since it exceeds the standard 200k-token context window. The way to keep a 1M token window was to migrate to Claude Opus 4.6 or Claude Sonnet 4.6, which offered it in full at standard pricing without any beta header. The header that would stop having an effect on the two older models was `context-1m-2025-08-07`.